**Is there a full example anywhere of getting a Linux program into a Zoom Video SDK session? I keep finding fragments.**

Yes. Anthropic's knowledge-work-plugins repository on GitHub includes a partner-built Zoom plugin, which is a Claude plugin for planning, building and debugging Zoom integrations. Inside it, the file `skills/video-sdk/linux/examples/session-join-pattern.md` is the Session Join Pattern guide. The guide describes itself as a complete, working example of joining a Zoom Video SDK session on Linux. It covers four areas: generating the JWT (the signed token used to join), configuring the session, handling events and cleaning up. It opens with the system prerequisites, shows token generation in both Python and Node.js, and then moves to a C++ implementation that begins with the header file `BotDelegate.h`.